**After I lift the budget cap, which events confirm that my workflows are moving again?**

Watch for `workflow_run.status_running`. In Claude Managed Agents (beta), raising or removing a session's budget resumes the dynamic workflow runs that the budget paused. Each of them gets that event, including a run that had no thread at work. The session then reports `running` again, unless a call is waiting on your client.

If a run stays idle, consider what paused it. A budget change can't be counted on to resume a run that your own `user.interrupt` paused. For those runs, send a `user.message` asking the agent to resume.